Preparing to train new reviewers, a team lead wants a short checklist of the ways a change to the Anthropic Terraform provider can harm people who already depend on it.

REVIEW.md in the anthropics/terraform-provider-anthropic repository sorts breaking changes into five classes:

- The configuration is no longer valid.
- The same configuration plans differently.
- Existing state no longer reads, or reads as something else.
- The same plan applies differently.
- Requirements rise.

State here means what Terraform recorded for users under the old provider. The lead should not present the five classes as exhaustive, because REVIEW.md describes them and their entries as "Examples, not a closed list". The deciding test is broader: if an existing user is worse off, the change counts as breaking. A reviewer who finds harm that matches no listed entry still reports it.